On her morning train, a paralegal named Noor listens to Claude explain topics for an evening course. The speech moves at a speed that doesn't suit her note-taking, and she would also like a different-sounding voice. She has looked around the app between chats without finding the control.

In the Claude mobile app (iOS and Android), the control appears during voice mode, the beta feature for spoken conversations that is available on all plans. While chatting with Claude in voice mode, Noor taps the settings button in the bottom left corner, then taps her preferred voice and pace.

So she starts voice mode first, with the sound wave symbol next to the microphone icon, and adjusts from there. On the web and desktop the voice is changed elsewhere, in Settings > General under Voice settings.